**Got `"content": null` in a `compaction` block from the Claude Messages API. What now?**

Hold on to your original messages. A `null` value means threshold compaction (beta, header `compact-2026-01-12`, edit `compact_20260112`) produced no summary. The API ignores such a block, so no compaction took place and your earlier messages are still the conversation. Code that trims history whenever it sees a `compaction` block should first confirm that the block contains a summary.

The empty value looks different across SDKs: `None` in Python, `nil` in Ruby, `Optional.empty()` in Java and `""` in Go. With `pause_after_compaction` enabled, the API pauses even when it writes no summary, so a pause doesn't prove that one exists.